`cowork` and `cowork_remote` are separate values of `product_surface`, the product identifier in Compliance API session responses for Claude Enterprise organizations. `cowork` denotes a local session: Cowork in Claude Desktop, running on the user's machine. `cowork_remote` denotes a remote session: Cowork running in the cloud in an Anthropic-managed environment. That second value includes sessions started on claude.ai web or mobile and cloud runs of Cowork scheduled tasks. Coverage of both is stable.